**Reading union values and redirecting Vertex requests in Java**

Properties that a union type's variants have in common got their own accessors in the Anthropic Java SDK on 2026-08-07, in release 2.53.0. Six days later, discriminated unions gained an accessor that exposes the discriminator as a typed enum. Vertex users received the ability to override the base URL in that later release too, which was 2.54.0, dated 2026-08-13.